**agents-md mod: what triggers a nested AGENTS.md**

The agents-md mod, a Claude Code plugin that loads `AGENTS.md` as project instructions, attaches a subdirectory's nested `AGENTS.md` only on a text `Read`. Claude Code's engine has more triggers for a directory's `CLAUDE.md`: it also attaches that file for a file `@`-mentioned in the prompt, for the file or selection open in the IDE, and for the `Read` tool's notebook, image and PDF results. This difference holds in the modes that load `AGENTS.md`, `claude-md-or-agents-md` (the default) and `claude-md-and-agents-md`.